**`client.organization.plugins.installationSettings.list`**

`client.organization.plugins.installationSettings.list(pluginID, { ...params })` is the Anthropic TypeScript SDK method that lists the installation settings of one organization plugin. It takes the plugin ID first and a params object second. The underlying request is GET /v1/organizations/plugins/{plugin_id}/installation_settings, and the method returns a `PluginInstallationSettingsPageCursor`.

```ts
// Returns PluginInstallationSettingsPageCursor
const settings = await client.organization.plugins.installationSettings.list(pluginID, { ...params });
```